# A short glossary for developers adding Claude's memory tool

Claude's memory tool keeps files under `/memories` so that knowledge carries from one conversation to the next. It is available on all Claude 4 and later models. The terms below come up in almost every integration.

**Tool entry.** The object placed in the request's `tools` array to turn memory on:

```json
{"type": "memory_20250818", "name": "memory"}
```

Those two fields are the whole configuration. `memory` is the only accepted value for `name`.

**Anthropic-provided tool.** A tool whose input schema the developer does not define. Memory is one, so the entry above carries no schema.

**Handler.** The client-side code that carries out each memory command against storage the application owns.

**Memory helper.** An SDK component that takes care of the tool interface and the tool-use loop, leaving only storage to the developer. Four SDKs have one. In Python and C# it is the class `BetaAbstractMemoryTool`, which you subclass. TypeScript offers `betaMemoryTool`, and Java defines `BetaMemoryToolHandler` for you to implement. The storage behind any of them can be disk files, a database, cloud storage, or encrypted files.

**`view`.** The command that reads memory. Its `path` may point to a directory or to a file.

**`view_range`.** An optional pair of numbers on `view` that applies to text files. `[1, 10]` asks for lines 1 through 10, and `[25, -1]` asks for line 25 through the last line.

**Image path.** A `path` ending in `.jpg`, `.jpeg`, or `.png`. The tool description that Claude receives says `view` displays such files, so a handler should expect `view` requests for them alongside requests for text.